`deny_reason` is text from an organization's AI security server that a member usually sees after the server denies a claude.ai upload in an Inference hooks file check (beta, Claude Enterprise). The organization's custom blocked prompt message usually follows it. Some screens and older versions of the apps can display a general error or no text instead. The refused file isn't sent, and the member might need to remove it before sending what they typed.